**I thought Claude Code only showed its AWS-specific auth errors if you had configured `awsAuthRefresh`. I never set it, so why am I seeing one?**

That was true of older versions. Before Claude Code v2.1.273, the messages `AWS credentials expired or invalid` and `AWS authentication failed` appeared only when `awsAuthRefresh`, the setting that names an AWS credential refresh command, was configured. From v2.1.273, they can appear without it.

Seeing either message therefore doesn't imply that the setting exists in your configuration. Since you have no `awsAuthRefresh` command to run, refresh the credential you use yourself, whether that is an SSO sign-in, access keys, an API key, or a proxy token. If the hint says credentials are managed by this environment, retry or contact your administrator instead.